**Could someone show a full working request for a Claude API environment with pandas and numpy that can't roam the whole internet?**

This call to the beta Create Environment endpoint, `POST https://api.anthropic.com/v1/environments`, builds a Python `cloud` environment with `limited` networking:

```bash
curl https://api.anthropic.com/v1/environments \
    -H 'Content-Type: application/json' \
    -H 'anthropic-version: 2026-10-21' \
    -H 'anthropic-beta: managed-agents-2026-04-01' \
    -H "Authorization: Bearer $ANTHROPIC_API_KEY" \
    -d '{
          "name": "python-data-analysis",
          "config": {
            "type": "cloud",
            "networking": {
              "type": "limited",
              "allow_package_managers": true,
              "allowed_hosts": ["api.example.com"]
            },
            "packages": {"pip": ["pandas", "numpy"]}
          }
        }'
```

`allowed_hosts` names the domain the container can reach, here `api.example.com`. The `pip` array lists the Python packages to install. Keep `allow_package_managers` at `true`, because `limited` networking requires it whenever `packages` are specified.